**`/v1/compliance/apps/sessions/remote`**

`/v1/compliance/apps/sessions/remote` is where the Compliance API exposes Cowork sessions that were started on claude.ai web or mobile. Two calls were released on August 3, 2026, in beta for Claude Enterprise organizations:

```
GET /v1/compliance/apps/sessions/remote
GET /v1/compliance/apps/sessions/remote/{session_id}/messages
```

The first lists sessions and the second returns the transcript of one. They take the existing Compliance Access Key with the `read:compliance_user_data` scope. On August 26, 2026, the session endpoints came out of beta for Cowork sessions.